A freelance translator keeps her client documents in online folders and wants Claude to open a contract, fix a paragraph and save the result without her copying text back and forth. Her files are stored in a service called Folder, so she looks for something that links Claude to it.

The Claude Marketplace on claude.com lists a plugin named Folder. Its listing describes the purpose in one line: "Find, read, save and edit files in your Folder folders." Those four verbs match her task, since she needs the contract found, read, edited and saved again.

To get it, she opens the listing at claude.com/marketplace/plugins/folder and selects the "Add to Claude" button, which opens in a new tab.